One funnel stage losing over 70% of what enters it is described as almost always the most valuable finding a pulse report can surface, and it gets a red status. A loss of 50% to 70% at one stage is yellow, while green means every stage stays at or under a 50% loss. This claim and these default cutoffs come from the stage drop-off entry in the thresholds file of Anthropic's growth-pulse skill, within the small-business plugin.